What does the Python code look like once spiffe-helper supplies the identity token for an Idira Secure Workload Access (SWA) workload? It contains no credentials at all. spiffe-helper writes the JWT-SVID, a short-lived JWT carrying the workload's SPIFFE ID, to the path in `ANTHROPIC_IDENTITY_TOKEN_FILE`. The Workload Identity Federation IDs come from `ANTHROPIC_ORGANIZATION_ID`, `ANTHROPIC_WORKSPACE_ID`, `ANTHROPIC_SERVICE_ACCOUNT_ID`, and `ANTHROPIC_FEDERATION_RULE_ID`. With those five variables set, a bare `anthropic.Anthropic()` from the Anthropic Python SDK is enough to reach the Claude API.

```python
import anthropic

client = anthropic.Anthropic()  # settings come from the environment

reply = client.messages.create(
    model="claude-opus-5-6",
    max_tokens=1024,
    messages=[{"role": "user", "content": "Summarize SPIFFE in one line."}],
)
print(next(block.text for block in reply.content if block.type == "text"))
```